`match` is the block of a federation rule that lists what a Google identity token must contain for Workload Identity Federation with the Claude API. For Google Cloud it holds an `audience` string and a `claims` object:

```json
"match": {
  "audience": "https://api.anthropic.com",
  "claims": {
    "sub": "104892101234567890123",
    "email": "inference-worker@my-project.iam.gserviceaccount.com"
  }
}
```

Here `audience` is the value the workload requests from the metadata server, `sub` is the Google service account's numeric unique ID, and `email` is its readable address.